Building strong prompts from scratch for common use cases is one of four stated outcomes of a prompting course for Claude on Amazon Bedrock. The other three are knowing where Claude is strong and where it is weak, spotting common failure modes along with the '80/20' techniques for fixing them, and mastering how a good prompt is structured at the basic level. These goals open the README of Anthropic's Prompt Engineering Interactive Tutorial - Bedrock Edition, in the anthropics/courses repository.